# Code review: plugin loading in a TypeScript Agent SDK script

The submitted script loads a Claude Code plugin that is stored next to the script file, in `plugins/my-plugin`. It passed these options to the Claude Agent SDK's `query()`:

```typescript
options: {
  plugins: [{ type: "local", path: "./plugins/my-plugin" }],
  max_turns: 3
}
```

**Path.** A relative plugin path is resolved against the `cwd` option, which is not what the author intends here. To anchor the path to the script's own location, import `fileURLToPath` from `node:url` and apply it to a `URL` built from `import.meta.url`.

**Turn limit.** `max_turns` is the Python spelling, used in `ClaudeAgentOptions`. The TypeScript `options` object calls the maximum number of turns `maxTurns`, and it can sit beside `plugins`.

**Verification.** The script never checked that the plugin loaded, and the SDK skips a nonexistent plugin path while the session continues. The init message, which has `type` `"system"` and `subtype` `"init"`, reports `plugins`, `skills` and `slash_commands` as direct properties in TypeScript. Log all three.

The revised version:

```typescript
import { query } from "@anthropic-ai/claude-agent-sdk";
import { fileURLToPath } from "node:url";

const pluginPath = fileURLToPath(new URL("./plugins/my-plugin", import.meta.url));

for await (const message of query({
  prompt: "What custom commands do you have available?",
  options: {
    plugins: [{ type: "local", path: pluginPath }],
    maxTurns: 3
  }
})) {
  if (message.type === "system" && message.subtype === "init") {
    console.log("Loaded plugins:", message.plugins);
    console.log("Available skills:", message.skills);
    console.log("Available commands:", message.slash_commands);
  }
}
```

A teammate porting this check to Python should expect a different shape: there the values come from a `SystemMessage` through `message.data.get('plugins')`, `message.data.get('skills')` and `message.data.get('slash_commands')`.